**Q: I want to switch a Bundle Domain in the beta Claude Tag API between allowing and blocking. Updates are partial, so I can just send `action` by itself, right?**

No. Updates are partial in general, but `action` is the exception. A Bundle Domain allows or blocks requests in the sessions that can use a Bundle, and you change it with Update Bundle Domain:

```
POST /v1/organizations/claude_tag/bundles/{bundle_id}/domains/{domain_id}
```

A request that changes `action` must also send `ports`, `methods`, and `path_patterns`. For other changes your belief holds: any field you leave out stays as it was, and that rule also applies to the fields inside `match`. The Bundle Domain keeps its identifier through the update, so the same `domain_id` still refers to it afterward.